**Reference: the 18 tools of the Statsig connector for Claude**

The Claude marketplace listing for the Statsig connector, which links Claude to a Statsig project, names 18 tools. Half of them follow a regular pattern: three resource types, each with a create, a read and an update tool.

| Resource | Create | Read | Update |
|---|---|---|---|
| Gate | `gate_create` | `gate_read` | `gate_update` |
| Experiment | `experiment_create` | `experiment_read` | `experiment_update` |
| Dynamic config | `dynamic_config_create` | `dynamic_config_read` | `dynamic_config_update` |

The other nine fall outside that grid. Three share the `api_` prefix: `api_read`, `api_write` and `api_destructive`. Two more end in `_read`: `log_read` and `metric_read`. The last four are `discover_tools`, `fetch`, `get_context` and `search`.

**What decides which tools a user has.** The 18 names are the listed set. The tools actually available depend on the user's access and on the project's configuration. That access is fixed at connection time, when the user signs in to Statsig and picks both the project and the access level to authorize, and the connector then operates with that authorized project access.

**Conditions on changes.** Creating resources and making authorized configuration changes is possible with write access. Even then, the Statsig project's permissions and review requirements remain in force, and confirmation is required for updates and for sensitive operations.